The `external_user_details` object carries details about the end customer when you create a user profile with `POST /v1/user_profiles` on the Claude API. It is optional. `metadata` sits beside it as its own top-level object:

```json
{
  "external_user_details": {
    "entity_type": "individual",
    "country": "ES",
    "reference_id": "user-4821",
    "onboarded_at": "2026-03-15T10:00:00Z",
    "account_status": "active",
    "email_hash": "8fac453d04351152e705c17d1ce2a0f079400e2a0edf662e97d803427fd608c9"
  },
  "metadata": {
    "plan": "pro"
  }
}
```

This request returns the profile with its `uprof_` ID, and so does an empty `{}` request.